A tech lead hesitates before turning on an unattended review agent. The agent reads files and quotes them in its findings, and the file holding the API key sits right beside the script. She wonders whether the key could end up quoted in the review log.

`scheduled_review.py`, the Claude Cookbook's scheduled reviewer on the Claude Agent SDK for Python, covers this case by default. It denies itself `Read` access to its service directory, the folder it runs from (for example `/srv/reviewer`, which holds `reviewer.env`). That keeps the key file out of any finding.

The denial has a consequence for layout. A repository placed inside the service directory would be covered by the same rule, leaving the reviewer unable to read it. The script therefore refuses that arrangement outright at startup, with a `reason=repository-inside-service-directory` usage line. She keeps her team's repository elsewhere and passes its path as the argument.